An agent that should remember earlier mistakes from one session to the next relies on a memory store, a beta feature of Claude Managed Agents. Where the session runs can block that plan. Sessions on self-hosted environments go without memory stores on Claude Models on Google Cloud (Anthropic managed), which doesn't support them for those sessions, and on Claude Platform on AWS, where those sessions are unable to attach one.